**Advisor's gone from `tools` now. Safe to strip the beta flag too?**

Keep it. The Claude API advisor tool is in beta under the identifier `advisor-tool-2026-03-01`, and later turns still need that identifier after the tool is removed, so that the `advisor_tool_result` blocks in the history are accepted.

In the Python SDK, pass `betas=["advisor-tool-2026-03-01"]` to `client.beta.messages.create(...)`. The alternative is to send it as a header:

```
anthropic-beta: advisor-tool-2026-03-01
```

The flag only covers those leftover blocks. Removing the tool can still return a 400 while an advisor call is pending, or where the history-editing check is enforced, because the removal invalidates the thinking blocks already in the history. Changing or removing the advisor only in new conversations avoids both cases.